**Q: I passed our parent organization's ID to the Compliance API settings endpoint and it failed. Also, can I use a 404 there to tell that an organization was removed?**

The parent organization is not a valid target. `GET /v1/compliance/organizations/{org_uuid}/settings`, the effective organization settings endpoint, must be pointed at one of the organizations linked under the parent.

A 404 can't serve as an existence check, because four different cases produce an identical 404 Not Found:

- The organization is unknown.
- The ID is not a valid UUID.
- The organization sits outside your parent's tree.
- Your parent organization has no access to this endpoint.

Nothing in that status tells you whether the organization exists.